A robotics lab renamed its firmware repository from `acme/api` to `acme/api-v1`, and a new prototype repository reused `acme/api`. Weeks later, Claude in Slack can reach the prototype but not the firmware.

The cause is a months-old list replayed through Update Bundle Repositories in the Claude Tag API (beta, for Claude Enterprise organizations only). A Bundle holds the repository access attached to Slack channels or workspaces. Here its list had changed after the rename, so the Bundle already stored `acme/api-v1`, and the API accepted the former name.

Accepting a former name does two things. It grants access to whatever took that name, and it removes any renamed repository or GitHub organization left out of the request. Before sending a saved list, read the current one with Get Bundle Repositories, which uses GitHub's names at request time, and correct your copy.